**How to pick a role for a job that operates deployments**

Suppose an automated job on Claude Models on Google Cloud (Anthropic managed) starts deployments, suspends them during maintenance and reports on their runs. Access comes from Google Cloud IAM roles granted on the Google Cloud project, and a missing permission produces an HTTP 403 error.

**1. Write down the changes the job makes.** Every deployment write is a `POST` with a dedicated permission:

| Route | Permission |
| --- | --- |
| `POST /v1/deployments` | `deployments.create` |
| `POST /v1/deployments/{deployment_id}` | `deployments.update` |
| `POST /v1/deployments/{deployment_id}/archive` | `deployments.archive` |
| `POST /v1/deployments/{deployment_id}/run` | `deployments.run` |
| `POST /v1/deployments/{deployment_id}/pause` | `deployments.pause` |
| `POST /v1/deployments/{deployment_id}/unpause` | `deployments.unpause` |

With `deployments.get` and `deployments.list`, that makes eight permissions, and none of them deletes a deployment.

**2. Write down what it reads.** Run history comes from `GET /v1/deployment_runs` and `GET /v1/deployment_runs/{deployment_run_id}`. Both need `deployments.get`, as does `GET /v1/deployments/{deployment_id}`. The `deployments.list` permission belongs to `GET /v1/deployments` and doesn't authorize the run listing.

**3. Match the lists to a predefined role.** All six writes are in `roles/claude.user` and `roles/claude.admin`, so the User role is sufficient for this job.

**4. Consider splitting off the reporting.** A component that only reads runs works with `roles/claude.viewer`. That role also reads memory stores (`memoryStores.get`, `memoryStores.list`) and dreams (`dreams.get`, `dreams.list`; Dreams is a research preview feature), and it can't modify any of them.

**5. Confirm availability.** Some routes might not be available to a given organization, so check feature support before relying on them.